**Five mistaken beliefs about Claude citations, corrected**

Citations is the Claude API feature that returns the document passages supporting Claude's claims.

**"It is a beta limited to a few models."** The feature is stable, and every active Claude model supports it, including `claude-opus-5-6`, `claude-sonnet-5-6` and `claude-haiku-5-5`. It runs on the Claude API, Amazon Bedrock (bedrock-runtime included), Claude Platform on AWS, Microsoft Foundry, and Claude Models on Google Cloud in both the Anthropic managed and Google managed variants.

**"I can enable it for only the important documents."** The setting `citations.enabled=true` goes on each document block, but one request cannot combine citation-enabled documents with documents that lack the setting.

**"A chart in my PDF can be cited."** Claude cites text only. PDFs are one of three supported formats, alongside plain text and custom content documents, yet images inside a PDF are not citable.

**"The API splits every document the same way."** Chunking, the division of content into the smallest citable units, depends on the type. Plain text is cut into sentences. For a PDF, the API first extracts the text and then cuts it into sentences. The content blocks of a custom content document are used exactly as provided, with no additional chunking.

**"A well-written prompt picks quotes just as well."** In Anthropic's evaluations, the citations feature was significantly more likely than purely prompt-based approaches to cite the most relevant quotes from the documents.